A wine importer manages its Claude Enterprise (claude.ai) staff list from three places: a saved cURL command, a Python script and a terminal tool. A new developer notices that only the cURL command spells out any headers and asks whether the other two are missing something.

They are complete. Every Admin API user-management request must include the `anthropic-version` header, which names an API version, whether it lists members, creates invites or reads groups. Who adds it depends on the client.

With cURL, the caller supplies it, alongside the Enterprise Admin API key in the `x-api-key` header. The SDK and the `ant` CLI send both the key and `anthropic-version` on the caller's behalf. In the Python script, setting `ANTHROPIC_API_KEY` to the Admin API key and creating `anthropic.Anthropic()` is all the setup those headers need.